A furniture manufacturer has built a Claude tool that helps its planners summarize supplier emails. Only employees use it, and no customer ever sends a prompt. The developer has heard of a way to extend safeguards to staff and wonders whether that is the path to follow, since all of the usage is internal.

It is the wrong path. The internal-organization route to Enterprise Frontier Safeguards (EFS), a beta feature, exists for companies that serve Claude to their own customers and offer those customers EFS. In that route, the internal organization is a separate one for staff, linked to the organization that carries customer traffic.

Because the manufacturer doesn't serve Claude to customers, it follows the standard EFS setup on Claude Platform instead. The deciding question is whether the company serves Claude to customers, and here the answer is no.